Incoming invoices at an accounting firm must each be filed under a single ledger category, and every category is a tool. The developer's retry loop resends the request whenever Claude replies with prose or picks two categories.

The Claude API can replace that loop. Set the `tool_choice` type to `any` or `tool` and add `disable_parallel_tool_use: true` inside the same object; Claude then calls exactly one tool:

```json
{"type": "any", "disable_parallel_tool_use": true}
```

Check the model first. Those two types need forced tool use, which Claude Opus 5 supports. Models without forced tool use reject `any` and `tool` with a 400 error. On them, fall back to:

```json
{"type": "auto", "disable_parallel_tool_use": true}
```

The fallback is a weaker promise: at most one call. Double filing is prevented, but a text-only reply remains possible, so the firm's code still has to handle it.